**Q: Can Claude's Zscaler plugin show what our organization exposes to the outside world?**

The Zscaler plugin in the Claude marketplace includes `easm-review-attack-surface`, a skill that reviews an organization's external attack surface using Zscaler EASM, the attack surface product in the Zscaler platform. According to its description, the skill lists organizations and then retrieves findings, which include exposed services, vulnerabilities and misconfigurations. It also checks for lookalike domains. EASM is one of six products the plugin covers, alongside ZPA (private access), ZIA (internet access), ZDX (digital experience), ZCC (client connector) and Z-Insights (analytics).